A single Markdown file can define a managed agent, with settings in the frontmatter and the system prompt written as the body text. In Anthropic's claude-quickstarts self-hosted Docker demo that file is `agents/sandbox-demo.md`, and a companion file, `environments/self-hosted.yaml`, declares the environment. Neither resource is created until the user has seen a plan and approved it. The command that reads both files, shows the plan and creates the agent and environment is `ant apply`.